**Worked example: triaging scan leads in a support chatbot**

A team is moving its Claude API support bot to Claude Haiku 5.5. The model has preserved thinking: replayed `thinking` blocks stay valid only while the system prompt, tools and messages before them match what each block's `signature` recorded. An engineer points the Python helper script at the repository.

```text
python3 shared/preserved-thinking-migration/prefix_diff.py --scan path/to/repo
```

The result is a list of `file:line` locations sorted into causes. The scan's patterns include prompt builders that read timestamps or the environment, regexes that strip reminder tags, sliced message arrays, trimmed tool results and filtered thinking blocks. It also looks for tool lists changed after the session starts, a state-rebuilt opening message, conversions through the app's message model, media caps and re-signed URLs. Here two leads come back.

The first is a regex that removes reminder tags. Reading the code shows that the bot appends a reminder to the user's turn for a single request and deletes it on the next. Diffing consecutive captured requests confirms the edit:

```text
messages[2] (user) content[1] (text) removed: {"text":"<reminder>Answer in one sentenc...
```

The second lead is a clock read in the prompt module. The engineer treats it as something to read, since a regex match is not yet a finding. The diff shows that `system` really changes:

```text
system[0] changed at char 53: "... Be concise." -> "... Be concise. Current time: 2026-09-02T15:04:05Z."
```

That result prompts a manual search of `system` and the first user message for other per-request values, such as an account line, feature flags or a turn counter. The hand review continues across the codebase, because edits the patterns do not recognize produce no lead.